**Q: Say a design clears every computational check in binder-gauntlet. What bench work is left?**

Item B10 of the binder-gauntlet skill, from Anthropic's anthropics/life-sciences repository, lists what must go to the lab regardless of how a designed binder performed computationally:

- expression, solubility and SEC (size-exclusion chromatography)
- affinity and kinetics
- a specificity panel
- Tm (melting temperature)
- protease/serum stability
- the structure of the complex
- in-vitro immunogenicity
- any PK (pharmacokinetics)

The list closes Part B, the skill's per-design developability profile, and it applies to a design that passed everything just as it does to any other.